The Zoom Video SDK for Linux is a C++ library, as the `video-sdk/linux` skill of the Zoom plugin in Anthropic's knowledge-work-plugins repository describes it. The skill names five things that the SDK enables: headless video conferencing bots, capture and injection of raw media, cloud recording, live streaming and real-time transcription. The Zoom plugin itself is a Claude plugin for planning, building and debugging Zoom integrations.